Ad Library by Markifact holds the Verified developer tier in the Claude marketplace. The marketplace explains that Verified plugins come from developers whose identity Anthropic has verified, and in this case the developer is Markifact. The plugin, which searches ad libraries from Claude, is filed under two categories: Marketing and Websites.